`max_tokens` in the Claude API is a per-request limit, and that stays true when thinking is combined with tool use. A tool loop is the cycle in which Claude calls a tool, the application returns the result, and Claude continues. The whole loop counts as one assistant turn, however many requests it takes. Since `max_tokens` is applied to each of those requests separately, it does not bound the turn. A loop that takes six requests has the limit applied six times.